The `memory_store` prefix has three webhook types in Claude Managed Agents: `memory_store.created`, `memory_store.archived` and `memory_store.deleted`. They report that a store was created, archived or deleted. The created event is not limited to stores that you make yourself; it also fires when an Anthropic-operated process clones one of your stores. There is no `memory_store.updated` type.